# Worked example: tracing a merge command from a PR Steward session

PR Steward is the Claude Code agent that works on a team's open GitHub pull requests, each in a cloud session. It acts as the Claude GitHub App, or on GitHub Enterprise Server as the app that the organization created. It is designed not to approve or merge pull requests. This example asks what would happen if a session in an Anthropic-hosted environment nevertheless ran a command to merge a pull request into `main`.

**Step 1: permission rules.** These rules deny the usual commands for merging, turning on auto-merge, and force-pushing. They match on the command's text, so a usual merge command stops here, while an unusual wording may match no rule.

**Step 2: auto mode's check.** A command that no rule matches is judged by auto mode's check. That check is a model's judgment, which means a command written another way can pass both steps.

**Step 3: Anthropic's service.** Merging is not among the requests that the service refuses. It leaves the request to GitHub's branch rules.

**Step 4: GitHub's branch rules.** The result now depends on the team's configuration of `main`:

- With no rules on `main`, branch rules do not control the request.
- With required reviews, and the Claude GitHub App absent from each ruleset's bypass list, GitHub enforces those reviews.
- With a classic branch protection rule, enforcement also depends on keeping the app off the **Allow specified actors to bypass required pull requests** list.

The team in this example therefore uses branch protection on `main` to require the approvals it wants before anything merges.